**Secondary Endpoint Measurements in Section 8.1**

Secondary Endpoint Measurements is the part of Section 8.1 in which the clinical-trial-protocol skill, in Anthropic's anthropics/healthcare repository, has Claude describe each of a protocol's 2-5 secondary endpoints. Every endpoint gets a measurement procedure written in detail similar to that of the primary endpoint. The entry also specifies the validated instrument's name, version and scoring, the timing per the Schedule of Activities, the assessor who performs it and quality control.